A developer at a furniture retailer is scripting ad launches with the QuickDesign CLI and needs to know when a batch has really finished and which ads broke along the way. A Meta publish job can be followed in two ways: by adding `--wait` to `quickdesign meta publish`, which tracks it inline, or with a separate command:

```bash
quickdesign meta publish-status <jobId> --watch --human
```

The job is terminal, meaning finished, when `completed_tasks + failed_tasks === total_tasks`. A finished job can therefore include failures, so her script looks at both counts.

Each task moves through these statuses:

```
pending → uploading_media → creating_adset → creating_ad → completed | failed
```

A task that ends in `failed` carries an `error_message`, which she reads to find out what went wrong with that ad.